# Annotated reading: the parts of `get_weather`

The JSON below is one entry for the `tools` parameter of a Claude Messages API request. It defines a user-defined tool, meaning one whose schema the developer writes.

```json
{
  "name": "get_weather",
  "description": "Get the current weather in a given location",
  "input_schema": {
    "type": "object",
    "properties": {
      "location": {
        "type": "string",
        "description": "The city and state, e.g. San Francisco, CA"
      },
      "unit": {
        "type": "string",
        "enum": ["celsius", "fahrenheit"],
        "description": "The unit of temperature, either 'celsius' or 'fahrenheit'"
      }
    },
    "required": ["location"]
  }
}
```

**`name`.** The value has to fit `^[a-zA-Z0-9_-]{1,128}$`. `get_weather` fits, while `get weather` would not because of the space.

**`description`.** This plain text field is meant to explain in detail what the tool does, when it should be used and how it behaves. The single line here is a minimal illustration.

**`input_schema`.** A JSON Schema object spells out the parameters. Only `location` appears in `required`, so `unit` can be left out. When `unit` is given, `enum` limits it to `celsius` or `fahrenheit`.

**Absent: `input_examples`.** This optional array holds sample input objects, and each must be valid under `input_schema`. `{"location": "Denver, CO", "unit": "fahrenheit"}` would qualify, but `{"unit": "kelvin"}` would fail twice: it lacks `location` and uses a value outside the enum. A clear description takes priority over examples, which are most useful for tools with complex inputs, nested objects or format-sensitive parameters.

**Absent: other optional properties.** `cache_control`, `strict`, `defer_loading` and `allowed_callers` are among the properties that any single tool definition may add. This one uses none of them.